**Do I need to scrub in-progress wording every time I merge async results?**

*I learned that "still running" text can make Claude call `wait`, so I assumed all such phrases must go.*

That warning applies to one kind of block. On the Claude Messages API, after you leave a response out of `messages`, a new result for an async call goes into your last `user` message. If that message has a progress update (a later result sent while the call is running), you merge both outputs into one block with the new `status`. Words such as "so far" can stay, because the API tells Claude a late result's `status`. A call's first running result is different: when the call finishes, you replace that block with the final result alone, keeping the job ID.